`kms:ViaService` is a condition attached to the `kms:GenerateDataKey` and `kms:Decrypt` permissions in the Amazon S3 setup file for Enterprise Frontier Safeguards (EFS) customer-owned storage, which is in beta. It names Amazon S3 in the bucket's region, so a role can use the key to encrypt and decrypt only through Amazon S3 and not by calling AWS KMS itself. Each role's KMS permissions are also limited to the one KMS key that the setup file creates for the bucket.